Lars maintains a CI pipeline that runs Claude Code. He installs dependencies from a hook tied to the beginning of a session, and the slow install repeats whenever a session is resumed.

Hooks are commands that Claude Code runs at lifecycle events, and Lars picked the wrong event. `SessionStart` fires when a session begins or resumes, and `SessionEnd` fires when a session terminates. One-time preparation in CI or scripts is the job of `Setup`, which fires when Claude Code is started with `--init-only`, or with `--init` or `--maintenance` in `-p` mode.

```json
{
  "hooks": {
    "Setup": [
      {
        "hooks": [
          { "type": "command", "command": "npm install" }
        ]
      }
    ]
  }
}
```

He adds a pipeline step that launches Claude Code with `--init-only` to trigger it.